To let `crossOriginIsolated` become true in the browser, a Zoom Meeting SDK Web app needs to be served with the required COOP/COEP headers. Doing so addresses missing cross-origin isolation, which lies behind many gallery view and performance issues according to the partner-built Zoom plugin for Claude. That plugin's Meeting SDK Web reference on SharedArrayBuffer and gallery view places the header change first among its remedies.